**One helper function, two kinds of credential**

*Our HTTP wrapper for the Claude API sometimes gets an access token and sometimes a Developer API key. Can I standardize on one header for both? I was leaning toward `x-api-key`.*

Standardize, but on `Authorization`. It accepts both kinds of credential:

```http
Authorization: Bearer <token>
```

Here `<token>` is either an access token or a Developer API key. Choosing `x-api-key` would suit only half of your cases, because that header takes a Developer API key and access tokens don't go in it. It exists as the legacy fallback for `Authorization`. The rule on what is required: `Authorization` must be present unless `x-api-key` is set, and `x-api-key` itself is optional.